Amazon Bedrock and Google Cloud isolate Claude prompt caches per organization. The Claude API, Claude Platform on AWS and Microsoft Foundry draw the line more narrowly, isolating caches per workspace. One rule is common to all five platforms: a cache entry is never shared across organizations. Note that the two AWS-related offerings differ, with Amazon Bedrock scoped to the organization and Claude Platform on AWS scoped to the workspace.